**After an MCP SEP is presented, who starts the vote, where does it happen, and who gets a ballot?**

The named maintainer sponsor opens it. Under SEP-3398, the Model Context Protocol release cycle proposal accepted on 2026-10-14, the vote is recorded, takes place in the maintainer Discord server, and runs for seven calendar days. The sponsor links the voting record from the SEP pull request.

Three things appear in that record: the proposal revision under vote, the closing time, and the eligible voters. Eligibility covers the current Core Maintainer group, with Lead Maintainers included and emeritus members excluded. The group counts as it was recorded at the moment voting opened.